**We run Claude Managed Agents to produce a single report per session. Right now we send a prompt, inspect the result, and send corrections by hand. Is there a built-in way to have it iterate until the report meets our bar?**

Yes: start the session with a `user.define_outcome` event instead of `user.message`. This is the default kickoff whenever the session's job is one checkable deliverable, such as an artifact, a report or a PR. You describe the deliverable and supply a rubric, which is the set of criteria it must meet. The harness grades each iteration against that rubric, and the agent revises until the work passes. In the TypeScript SDK's beta namespace it looks like this:

```typescript
await client.beta.sessions.events.send(session.id, {
  events: [
    {
      type: "user.define_outcome",
      description: "Write a competitor-pricing report as report.md",
      rubric: { type: "text", content: "- Every claim cites a source URL" },
    },
  ],
});
```

The optional `max_iterations` field caps the number of iterations.